# Troubleshooting plugin marketplace sync in Claude Desktop on 3P

A plugin marketplace is the `marketplace.json` catalog, hosted in git or over HTTPS, from which Claude Desktop on 3P syncs an organization's plugins to devices.

**A change pushed to a plugin's own repository hasn't arrived.**
This is expected when the marketplace lists a plugin that lives in a separate git repository. Devices get the change once the marketplace itself changes, or when a user refreshes the marketplace or updates the plugin.

**A plugin in another repository is cloned without the marketplace credential.**
For a git-hosted marketplace, Claude Desktop applies the marketplace's credential to that clone only when the plugin's repository is on the same git host as the marketplace. Hosts shared by many organizations, such as `github.com`, add a second test: the two repositories need the same owner. Compare the host and the owner of both.

**One plugin from an HTTPS marketplace is missing or still on its old version.**
Claude Desktop checks each zip archive against its listed `sha256` before unpacking. An archive that fails to download or doesn't match its digest is not installed. The other plugins remain available, and a device that already had the plugin keeps the earlier version. Check the archive's `url` and `sha256`.

**Nothing from an HTTPS marketplace was installed.**
Look at the app version. Before Claude Desktop 19.39161.0, a single failed archive causes the app to install nothing from that fetch and to retry on the next sync.

**Devices can reach neither a git server nor an HTTPS file host.**
Deploy the plugins from a directory instead of a marketplace.